**Why would `input` be an object in the start event while `partial_json` is a string? I expected the deltas to be little objects that I merge into it.**

The two values do different jobs, and the mismatch in streamed Claude tool use is intentional. The `input: {}` that arrives in `content_block_start` marks the slot that the `tool_use` block occupies in the content array. The `partial_json` strings carried by the `input_json_delta` events build the real value.

Merging is therefore the wrong operation. Each fragment is a piece of text, so you append it to a string, and you parse that string after `content_block_stop`. The parsed result is the tool's input. Guard the parse, because fine-grained tool streaming (`eager_input_streaming`) sends fragments without server-side validation.